Before her team installs anything new, Priya, an operations lead at a pet-supply subscription company, likes to know exactly what comes with it. A colleague has suggested a Claude plugin for their Subbly store, and she asks what parts it contains.

The listing for Subbly Ecommerce Toolkit in the Claude marketplace shows six included components:

- `subbly`, the starting point for any Subbly task
- `subbly-cart-and-checkout`, for storefront cart and checkout code
- `subbly-catalog`, for what the store sells
- `subbly-coupons`, for coupons and discount codes
- `subbly-customers-and-orders`, for customers, orders and billing
- `subbly-store-insights`, for business questions answered from live data without changing anything

Priya can match these six names against her team's jobs. The support staff's work lines up with `subbly-customers-and-orders`, while the marketing person's promotions line up with `subbly-coupons`.